A cloud administrator inherits a request template that starts agent sessions under a chosen IAM role. After a colleague edits it, session creation returns 400 errors. The template now sends both `role_arn` and `execution_identity`, and sometimes fills `role_arn` with `""` when no role is wanted.

Both habits break the beta Create Session endpoint for Claude Managed Agents on Amazon Bedrock (`POST /anthropic/v1/sessions`). The optional `role_arn` names the IAM role in your account that the session runs as, in up to 2048 characters. It is the older name for `execution_identity`, and every rule of that field applies to it.

A request carrying both fields fails with a 400 error. An empty string does not count as leaving `role_arn` out and also fails with a 400. The fix is to send only one of the two fields and to drop the `role_arn` key when it is unused.

```json
{ "role_arn": "arn:aws:iam::111122223333:role/SessionRunner" }
```